Claude for Outlook is the email add-in in Claude for M365, the Claude-powered add-ins for Microsoft 365 apps. It can triage the inbox, draft replies in the user's voice, summarize threads, and find meeting times. One prerequisite applies before rollout: admins must complete a Microsoft Graph consent. That consent is a one-time step, and it has to be finished before Claude for Outlook is deployed.